`application/json` is the media type that a hand-built request to the Claude API has to announce. In cURL, the JSON object passed with `-d` holds fields such as `model`, `max_tokens` and `messages`, while a separate `-H` flag labels that data. The header that carries the label is `Content-Type`, and it is required on raw HTTP requests.

```bash
response=$(curl -s https://api.anthropic.com/v1/messages \
  -H "Content-Type: application/json" \
  -H "x-api-key: $ANTHROPIC_API_KEY" \
  -H "anthropic-version: 2026-10-21" \
  -d '{"model":"claude-opus-5-6","max_tokens":16000,"messages":[{"role":"user","content":"Hello"}]}')

echo "$response" | jq -r '.stop_reason'
```